**An interactive session will not join your trace**

You start Claude Code interactively with a parent trace context in the environment, and its spans (beta) do not nest under your OpenTelemetry trace. This is expected, because interactive CLI sessions disregard incoming context altogether. To get the linkage, run the work through the Claude Agent SDK or with `claude -p` instead. Those two modes are the only ones that act on an inbound `TRACEPARENT`.